Readers of a testimonial are told whether its author is a current client or a non-client, whether compensation was provided, and what material conflicts exist. Readers of a third-party rating are told the rating, its award date, the period it covers, the provider, and whether compensation was paid to receive or promote it. Those items fill the testimonial and third-party rating templates in the July 2026 SEC compliance checklist of Anthropic's Claude for Financial Advisors plugin, to be adapted to each firm's approved language.